**We never touched `autoModeEnabled`. Is it still OK to allow the Microsoft 365 send tools in Claude Desktop and let the classifier catch bad calls?**

The classifier won't catch them in that setup. Tasks in Claude Desktop offer Auto mode, the mode in which a safety classifier checks Claude's calls, only if `autoModeEnabled` is `true`. If it isn't, a `toolPolicy` `allow` for the local Microsoft 365 connector's send and calendar tools, such as `outlook_send_mail` or `outlook_delete_event`, removes the prompt and nothing checks the calls.

Turning Auto mode on leaves other gaps. The `allow` also lets a mod's own calls to the tool run with no prompt and no check, in Auto mode too. Tasks in Manual or Accept edits mode and all Chat conversations also run the tool unchecked.